# Briefing: Files and Environment Variables of the Claude Code Discord Plugin

**What it is.** The Discord plugin is one of Anthropic's channel plugins in the `claude-plugins-official` repository. Its MCP server connects a Discord bot to Claude Code, forwards the messages that the bot receives to Claude, and offers tools for replying, reacting and editing messages.

**The token.** The bot token is held in the variable `DISCORD_BOT_TOKEN`, and there are three ways to supply it. Running `/discord:configure` followed by the token writes `DISCORD_BOT_TOKEN=...` to `~/.claude/channels/discord/.env`. That file can instead be written by hand, or the variable can be set in the shell environment. The shell takes precedence.

**The inbox.** Downloaded attachments land in `~/.claude/channels/discord/inbox/`. They are not fetched automatically: the `<channel>` notification gives each attachment's name, type and size, and the assistant calls `download_attachment(chat_id, message_id)` when it wants the file. The tool saves all attachments of that message, including an older one found with the history tool `fetch_messages`, and returns file paths and metadata.

**Several bots.** `DISCORD_STATE_DIR` lets multiple bots run on one machine with different tokens and separate allowlists. Each instance points the variable at its own directory.

**Access configuration.** The schema of `access.json` is documented in the plugin's ACCESS.md, along with DM policies, guild channels, mention detection, delivery config, skill commands, and setups for groups and multiple users. The IDs involved are numeric Discord snowflakes, copied by enabling Developer Mode and choosing right-click → Copy ID. Guild channels are opt-in, by channel ID.